**I'd like Claude Code to babysit a pull request and fix CI failures while I do other things. How does it know which PR to watch?**

Run `/autofix-pr [prompt]`. It spawns a cloud session that watches the PR for your current branch and pushes fixes when CI fails or reviewers leave comments.

The PR comes from your checkout: Claude Code detects the open PR for the checked-out branch with `gh pr view`. To have it watch a different PR, check out that PR's branch first and then run the command. You need the `gh` CLI, and you need access to cloud sessions.